**Tool design for programmatic tool calling: format and size of results**

Programmatic tool calling (Claude API, code execution `code_execution_20260120` or later) delivers tool results to code, and Claude deserializes them there. A tool built for it should therefore document its output format in detail, covering JSON structure and field types. It should return structured data, since JSON and other machine-readable formats work best for programmatic processing. Responses should also be concise, holding only the necessary data so that processing overhead stays low.